**Writing a parser for the simulator action event. Which fields tell me where it came from and which tool ran?**

Claude Code's `claude_code.host.mobile_simulator.action` OpenTelemetry event (v2.1.213 or later), which covers actions handled by Claude Desktop's built-in iOS Simulator tools, identifies its origin with four attributes:

* `event_origin` is `"sdk_host"`.
* `event_origin_server` is `"ccd_session"`.
* `sdk_host.device_platform` is `"ios"` for calls to the iOS Simulator tools.
* `sdk_host.tool_name` names the tool the call reached, written as `mcp__<server>__<tool>`, for example `"mcp__Claude_Code_iOS_Simulator__control"`.

The event also has all of Claude Code's standard telemetry attributes, an ISO 8601 `event.timestamp`, and `event.sequence`, a per-process counter that you can use to put events in order.